One-sided optimisation is what Claude Platform's eval health checklist says a one-sided eval produces: tuning against cases that only ever reward a behavior pushes the system toward that behavior alone. Search is one example, and the checklist extends the point to refusals, tool use and escalation. Each of these needs cases in both directions, some where refusing, calling a tool or escalating is right and some where it is wrong.